**"This kind of scan result can't be allowed."**

**This kind of scan result can't be allowed.** is a message in the banner of a skill or plugin in Claude Enterprise's **Organization settings**. It means the result from skill and plugin security scanning is one that can't be overridden by allowing the version. Allowing is the action that Owners, Primary Owners, and custom roles with **Libraries** set to **Can manage** otherwise use to let a blocked version through or remove a warning.